**Proposed diffs in VS Code: saving and focus**

A proposed diff in Claude Code for VS Code shows the proposed version on its right side. Version 2.1.331 (November 23, 2026) changed saving so that it accepts the diff only after the user clicks or types in that right side. A notification reports when a save is refused or when closing with Save applies nothing. Diffs coming from a terminal session were also changed: they open without moving keyboard focus, and beside a file with unsaved changes. The user answers them by clicking Accept or using the terminal.